A new domain means a new URL for each connector, which is why replacing a beta MCP tunnel in Claude Enterprise involves members as well as administrators. First, an Owner adds whichever connectors were not created while setting up the new tunnel. Members are then asked to connect again, and the old connectors remain available while they do. When members have connected, an Owner clears out every custom connector aimed at the old domain, using **Organization settings > Connectors**.